**Q: Total beginner here. How do I get started making an AI app inside Claude, and what happens if the first version is broken?**

Anthropic's July 25, 2025 instructions for Claude-powered artifacts start with one setup step: enable the interactive artifact capability in the Claude app. An interactive artifact is an app that interacts with Claude through an API. After enabling it, you describe what you want to create, and Claude writes the code for you. If the first version has problems, tell Claude what is wrong. Anthropic says that as you work together, Claude can debug and improve its own code based on your feedback.